**`go install` for the `ant` CLI**

`go install` builds the `ant` CLI, which includes a worker for Claude Managed Agents self-hosted sandboxes (beta), from source. It needs Go 1.26.11 or later and writes the binary to `$(go env GOPATH)/bin`; add that directory to `PATH` if it is missing.

```bash
go install github.com/anthropics/anthropic-cli/v2/cmd/ant@latest
export PATH="$PATH:$(go env GOPATH)/bin"
ant --version
```

The other routes are `brew install anthropics/tap/ant` on macOS and `curl -fsSL https://platform.claude.com/install/ant.sh | sh` on macOS, Linux or WSL. `ant --version` checks any of the three.